**Reading an event log from a Claude Messages API stream**

Printing `event.type` for every event is a quick way to learn how Claude delivers a streamed reply. This TypeScript SDK snippet does that:

```typescript
const stream = client.messages.stream({
  model: "claude-opus-5-6",
  max_tokens: 64000,
  messages: [{ role: "user", content: "Hello" }],
});

for await (const event of stream) {
  console.log(event.type);
}
```

A reply made of one short text block produces a log of this shape, with the number of deltas depending on the reply:

```
message_start
content_block_start
content_block_delta
content_block_delta
content_block_stop
message_delta
message_stop
```

The log contains all six event types of the stream. Three concern the message as a whole, and three concern a content block, which is one unit of the reply such as a piece of text or a `tool_use` request.

The first line, `message_start`, appears once per stream and holds the message metadata. Its counterpart, `message_stop`, also appears once, comes last, and signals that the message is complete.

Inside that frame, `content_block_start` announces that a text or `tool_use` block is beginning. Each `content_block_delta` then adds an incremental update, one per token or chunk, which is why this is the line that repeats. When the block finishes, `content_block_stop` closes it.

The name `message_delta` resembles `content_block_delta`, but its job differs. It carries updates at the level of the message, and it is where `stop_reason` (why generation ended) and the usage information are found. Code that watches raw events for either value should read them from `message_delta`.